**Timeline: League's adoption of Claude**

League makes software for health plans and providers. This sequence follows what its leaders said in Anthropic's customer Q&A with the company.

**December.** Opus 4.5 came out. Signy Roland, AVP of AI Transformation, said League ran no evaluation against the tools it was already using: "There was no eval." The company decided it needed the model and was willing to commit to a minimum spend, which it blew through very quickly. CEO Dan Galperin called what was released that month "a massive step function in the ability to agentically create and solve problems."

**January.** At League's company conference, Galperin announced that by mid-year he expected everyone on the team to be a manager of agents.

**Around March.** By Galperin's account that expectation was met, much sooner than the mid-year target.

**Across the rollout.** The Q&A reports that it took under a quarter for the 12-year-old regulated healthcare company to go company-wide on Claude Enterprise. Adoption of Claude stood at 80% when the company-wide rollout began and rose to 98%.

**At the time of the Q&A.** Roland said the finance team had more than 60 automated processes for month-end, quarter-end and payroll, all of it work once handled manually. Earlier tools could set up the plan or say which spreadsheet formula to use, she said, while doing the work itself was the part only Claude unlocked. Galperin said the whole R&D process was running on what League calls bets: a small team spends two or three weeks building out an ambitious idea previously ruled out as taking too long, then comes back with a working prototype to put in front of the market.